To find out which Compliance Access Key or Admin API key was used to query compliance data, look at the Compliance API's own Activity Feed. The key is identified by `actor.api_key_id`, which your client reads from activities where `actor.type` equals `api_actor`. Sending these records to your SIEM (security information and event management system) gives it a log of who made queries and at what time. Most Compliance API calls produce such a record, under the type `compliance_api_accessed`, and the filter `activity_types[]=compliance_api_accessed` narrows a request to them.